The role question in the product-legal plugin's cold-start interview (Anthropic's anthropics/claude-for-legal repository) asks whether the daily user is a lawyer or a non-lawyer, and its answer reaches every skill in the plugin. It sets each skill's work-product header and the way outputs are framed. A lawyer's outputs carry the header "ATTORNEY WORK PRODUCT." A non-lawyer's outputs get research framing instead, along with attorney-review checkpoints before a launch clears.